Go habits led the developer of a wedding-speech drafting tool astray. Wanting to troubleshoot prompt reuse from the opening message of each chat, and having no earlier message to point to, she passed a zero-value struct. The code compiled, yet the setting never went out with the request.

This is a pitfall of cache diagnostics in the Claude Go SDK: an empty `anthropic.DiagnosticsParam{}` sends nothing. The first turn must set `PreviousMessageID` to an explicit null, built with `param.Null[string]()` from the SDK's `param` package:

```go
import "github.com/anthropics/anthropic-sdk-go/v2/packages/param"
```

```go
// sends nothing
Diagnostics: anthropic.DiagnosticsParam{},

// correct for the first turn
Diagnostics: anthropic.DiagnosticsParam{PreviousMessageID: param.Null[string]()},
```

`Diagnostics` belongs on every turn. From the second turn on, `PreviousMessageID` is `anthropic.String(previous.ID)`, where `previous` is the prior response.